# Review comments on a team note about Claude Code artifact permissions

A teammate drafted onboarding advice about artifacts, the pages that Claude Code publishes from a session to claude.ai. The draft reads:

```text
1. Add an allow rule for the Artifact tool. After that, publishes never prompt.
2. The same rule lets Claude publish from files in any folder.
3. If a prompt mentions a file edit, the file is saved first, then published.
```

**Line 1: overstated.** In Manual or `acceptEdits` mode, Claude may make a small change to an artifact's file that it can't edit without your approval. A project file in Manual mode is one example. Claude Code asks before publishing that change even when an allow rule covers the `Artifact` tool, since the file edit needs approval in its own right.

**Line 2: incorrect.** Outside `bypassPermissions` mode, publishing from a file that Claude can't read without approval makes Claude Code either ask first or refuse the file; auto mode uses the classifier's review where approval would be needed. The `Artifact` allow rule is not treated as that approval. The note should tell people to add the file's folder as a working directory, using `--add-dir` when launching or `/add-dir` mid-session. Claude can then read the file without approval.

**Line 3: the order is reversed.** A publish prompt with a sentence such as `Also makes 1 edit to that file on disk.` signals a combined step, in which Claude changes the artifact's file and publishes it together. After approval, the page is published first, and the change is written to the file second.